Reviewing a junior colleague's pull request, a team lead notices that the console bot has no window and asks whether it really needs code that pumps operating system messages. According to the partner-built Zoom plugin's Windows Meeting SDK skill, an application using the Zoom Meeting SDK for Windows must run a Windows message loop, the loop that retrieves pending Windows messages and dispatches them. The reason the skill gives is that the SDK uses Windows COM/messaging for its async callbacks. Without `PeekMessage()`, the SDK still queues messages, but they are never retrieved or dispatched, so the callbacks never execute. The skill marks this step with the warning "WITHOUT THIS, CALLBACKS WON'T FIRE!" The core that the junior developer has to keep is:

```cpp
while (PeekMessage(&msg, NULL, 0, 0, PM_REMOVE)) {
    if (msg.message == WM_QUIT) {
        g_exit = true;
        break;
    }
    TranslateMessage(&msg);
    DispatchMessage(&msg);
}
```